An employee who enters a company email address at Claude sign-up may be offered the chance to join the employer's existing Team or Enterprise plan organization rather than open a standalone personal account. That offer appears only after an admin of the organization has switched the capability on, and it is not available where the organization has single sign-on (SSO) enabled. The capability behind it is called organization discovery.